To work out whether Claude can see a block rule while Claude Code is in auto mode (tool calls reviewed by a classifier instead of routine prompts), look at where the rule is stored. From user settings and managed settings, Claude can read the classifier's `autoMode.hard_deny` and `autoMode.soft_deny` lists as well as `permissions.deny` entries. From project settings, it can read `permissions.deny` entries. Readable rules may be quoted in Claude's replies, which is why secrets don't belong in them.